**Q: Why would Anthropic analyze usage data at all, and does it have a general approach for doing that privately?**

Anthropic analyzes data to gain insight into two things: the real-world impacts of AI systems and the usage patterns of its own products. Its approach is aggregated, privacy-preserving analysis, meaning the work is done on combined data while user privacy and the confidentiality of sensitive information are maintained. Clio is one example of this approach. It is a system that lets Anthropic see important trends and behaviors without compromising individual privacy or customer confidentiality. When Clio is used for research or aggregate product-usage analysis, its insights cover broad patterns only.